**Worked example: two Claude subscribers after the October 30, 2026 renaming**

Consider two people who subscribe to Claude. Priya is on the Max 20x plan, and Daniel is on the Max plan. The names are similar, but the renaming that Anthropic announced in the Claude changelog on October 30, 2026 concerns only the first: Max 20x is now called Ultra.

**Priya's case.** Because she is on Max 20x, Priya lands on Ultra without having to switch plans herself. Anthropic's wording is: "If you're on Max 20x, you move to Ultra automatically, with no price change." Her plan has a new name, and her price stays where it was.

**Daniel's case.** His plan is still called Max and is offered beside Ultra. Max is $100 a month. Its usage is expressed relative to Claude's Pro plan and covers two periods: Daniel has five times Pro's usage every five hours, and five times Pro's usage every week.

**What they have in common.** Suppose both want to use Claude Code. Each can, since Ultra and Max both include it. The same holds for two other benefits: Priya and Daniel each get priority access to new models and features, and each receives monthly API credits as part of the plan.